Zero data retention and HIPAA requirements can hold for the same application, and Claude can still save files in one session and read them in a later one. The Claude Platform feature that provides this recall is eligible under both headings. Its HIPAA status is plain "Eligible", while its zero data retention status comes with restrictions for Covered Models. That feature is the memory tool, used as `memory` on the Messages API endpoint `/v1/messages`.